# A state model for a message thread client

A client for message threads, a beta feature of the Claude Messages API that briefly holds a conversation on the server, can be described with three states. Every request goes to `POST /v1/messages` with the beta header `message-threads-2026-08-12`.

**State 1: no thread.** The client sends the request it would send statelessly, with all of `messages`, `system` and `tools`, and adds `"thread": {"type": "create"}`. The API files the conversation and Claude's reply under the response `id`. The client records that `id` and moves to state 2.

**State 2: threaded.** Each request carries only the messages added since the previous response, plus `"thread": {"type": "continue", "previous_message_id": "<previous response id>"}`. On success the client overwrites its saved `id` with the new one. An older `id` is of no further use, because each `id` can be continued once and a thread is append-only.

**Leaving state 2.** The exit is an HTTP 404 whose `error.details.error_code` is `"thread_not_found"`. It means the API can't continue the thread, and it gives no reason. The status code alone is not enough to trigger the transition: an unknown model also produces a 404, which is not a thread error. After confirming the code, the client replays. It returns to state 1 and sends its own full copy of the conversation, `system` and `tools` included, in a new create request, then continues from that response's `id`.

**State 3: unthreaded.** A second `thread_not_found` on the continue request right after a replay suggests that the API may be unable to store this conversation, for example because it is very large. The client then sends the conversation without the `thread` field.